**Toolset calls under `run_tools_eagerly=True`**

A toolset call, such as a browser or computer action, also runs while the reply streams when the Anthropic Python SDK tool runner has `run_tools_eagerly=True` and `stream=True`. The toolset's `confirm` is still asked before the call runs. Once one of a toolset's calls is held, that toolset's later calls in the reply wait with it until your loop body ends. Once one fails, the later calls are not run at all.